**Q: First try with Claude's MCP connector in Python. I don't want to pick tools yet. What's the plainest request that turns them all on?**

Define the Model Context Protocol (MCP) server, then add a toolset that only names it. With no further settings, the MCP connector (beta) enables all of the server's tools with default configuration:

```python
client = anthropic.Anthropic()

response = client.beta.messages.create(
    model="claude-opus-5-6",
    max_tokens=1000,
    messages=[{"role": "user", "content": "What tools do you have available?"}],
    mcp_servers=[
        {
            "type": "url",
            "url": "https://example-server.modelcontextprotocol.io/sse",
            "name": "example-mcp",
            "authorization_token": "YOUR_TOKEN",
        }
    ],
    tools=[{"type": "mcp_toolset", "mcp_server_name": "example-mcp"}],
    betas=["mcp-client-2025-11-20"],
)

print(response)
```

The call goes through `client.beta.messages.create` and passes a `betas` value. Keep `mcp_server_name` identical to the server's `name`, and include `authorization_token` when the server requires one.